**I got a 404, not a 403, and I use an access token. Unrelated to the sandbox rules, right?**

*My understanding was that the Managed Agents limited-sandbox restrictions mean a 403 on API keys. My sandbox script sends a Claude API access token and sees a 404.*

Both assumptions are too narrow. A Claude API call on the list of calls restricted from cloud sandboxes with `limited` networking in Managed Agents (beta) returns a 400, 403 or 404 error, so your 404 can come from the restrictions. API keys aren't the only credentials involved either: Claude API access tokens and other Claude credentials can fail on the listed calls too. Check whether your call is on that list, and match the error message with the limited-sandbox troubleshooting guide to find its fix.